A Claude Code corporate launcher, the script set with `CLAUDE_CODE_PROCESS_WRAPPER` (v2.1.208 or later, ignored on Windows), must not write to the terminal or standard output before Claude Code starts. Anything it prints before the `exec` is reported as the crash cause if the session dies before initializing. Text on standard output has a second effect: it reaches any program that reads Claude Code's output, such as a script that parses `claude -p` results.